**Why did web-style built-in tools just answer, while my own `get_weather` tool left the response hanging?**

*I gave Claude both kinds of tool through the Claude API and assumed Anthropic would execute them all.*

The response takes a different shape depending on who runs the tool. A server tool is run internally, and its results are folded into Claude's response with no extra step from you. A client tool, like your `get_weather`, is yours to execute. In that case the response ends with `stop_reason` set to `tool_use` and contains one or more `tool_use` blocks that describe the calls. Nothing has run yet at that point. Your code executes each tool and reports the outcome, errors included, in `tool_result` blocks, and Claude continues its response from those results.